"Typical, p50", "Slow, p90" and "Slowest, p99" are the options through which `/claude-api latency-optimize` learns which requests a Claude application's latency goal covers. Typical means the middle request, with half faster and half slower. Slow means the slowest 1 in 10, and Slowest means the slowest 1 in 100. The p99 option needs many tasks to be measured reliably. A p99 computed from a few dozen tasks is only a hint, and the workflow says so while still using the developer's choice.